`output_config` can hold more than one setting in the `anthropic` Python SDK, which matters when a dict-valued `output_format` is migrated for 1.x. If the Claude API call already passes `output_config`, for example to set `effort`, the schema dict is merged in as its `"format"` key. The existing contents of `output_config` are kept, not overwritten.

```python
# 0.x
client.beta.messages.create(
    ...,
    output_config={"effort": effort},
    output_format={"type": "json_schema", "schema": schema},
)

# 1.x
client.beta.messages.create(
    ...,
    output_config={"effort": effort, "format": {"type": "json_schema", "schema": schema}},
)
```